**Commands an untrusted repository can still run through Claude Code**

Leaving a folder untrusted doesn't stop all of its configuration from acting. Run `claude -p` or an SDK session in a folder whose workspace trust dialog you never accepted, or work interactively below a parent folder that holds the only trust, and Claude Code still picks up several things the project supplies. Those are the hooks defined in settings files, the `env` block, helper commands like `apiKeyHelper`, and, for a project skill, both its hooks and its `allowed-tools`.